Manual upload and repository sync are the two ways to add plugins to an organization marketplace on Claude's Team and Enterprise plans. Manual upload suits quick prototyping or one-off tools, plugins built by non-engineering teams, environments with no GitHub or GitLab access, and trying out a plugin before adding it to a synced repo. GitHub or GitLab sync (GitLab is in beta) is the recommended choice when plugins live in version control with CI/CD, when several developers collaborate on them, or when updates should propagate automatically.